Leila manages a driving school and reads little beyond the first sentence of her monthly growth report. This month revenue held up, but about four in five people who requested a callback never booked a lesson. Which should that first sentence cover?

The growth-pulse skill in Anthropic's small-business plugin (anthropics/knowledge-work-plugins) sets a threshold. A funnel stage is one step on the path from prospect to customer. If one stage is losing more than 70% of what enters it, the skill tells Claude that this drop-off is the headline sentence of the whole pulse, its growth report, regardless of what revenue did.

Leila's callback step is past that line, so it goes first. The skill's gotchas file reasons that the biggest drop-off is usually the highest-value finding and almost always cheaper to fix than a new campaign.